**Joining usage rows to your customer list**

Matching report rows against a table of Linked billing customers (Claude Platform OAuth, beta) won't line up one to one. Some customers find no match because their user profile had no usage during the period you asked about, and the report omits such profiles entirely. There can also be a leftover row tied to no customer, covering usage that didn't name a profile and anything metered apart from requests, code execution container time being one example. That leftover row is the one where the Usage and Cost Analytics API sets `user_profile_id` to null.